# Recipe: label every turn's cache diagnostics result in Python

**Goal:** log one label per turn for a Claude API conversation on `claude-opus-5-6`, using cache diagnostics to show how each request differs from the previous one.

The response's `diagnostics` field has three possible values, so the helper needs three branches: `null`, `{"cache_miss_reason": null}`, and an object with a reason attached. Reading `.type` is safe only in the last.

```python
import anthropic

client = anthropic.Anthropic()
SYSTEM = "You are an AI assistant analyzing a large document. <document>...</document>"

def label(response):
    if response.diagnostics is None:
        return "no divergence reported"
    if response.diagnostics.cache_miss_reason is None:
        return "pending"
    return response.diagnostics.cache_miss_reason.type

messages = []
prev_id = None
for text in ["Outline chapter 1.", "Outline chapter 2."]:
    messages.append({"role": "user", "content": text})
    response = client.beta.messages.create(
        model="claude-opus-5-6",
        max_tokens=1024,
        cache_control={"type": "ephemeral"},
        system=SYSTEM,
        messages=messages,
        diagnostics={"previous_message_id": prev_id},
    )
    print(label(response))
    messages.append({"role": "assistant", "content": response.content})
    prev_id = response.id
```

The loop begins with `prev_id = None`, appends `response.content` as the assistant turn, and saves `response.id` for the next call.

**Labels from the third branch.** The `type` has six values. `model_changed`, `system_changed`, `tools_changed` and `messages_changed` mark the first point of divergence. `previous_message_not_found` and `unavailable` mean that the API produced no comparison, so count them separately from real changes.

**Variation: adding tools.** Once requests carry a `tools` array, watch for `tools_changed`. It appears when tools are added, removed or reordered between turns, or when `input_schema` JSON is serialized non-deterministically. Build the list once, keep its order fixed, serialize schemas deterministically (sorting keys is one way), and send the same list each turn.